**Prototyping in the playground, but unable to make a key**

Prompts for a plant-identification app work well in the Claude Console playground, and the mobile engineer who wrote them wants to call the Claude API from a backend. She has no way to generate a credential. Her role in the team's workspace, a project area within a Claude Platform organization, is Workspace User, which grants playground use only.

Key creation starts one level higher. Workspace Limited Developers, Workspace Developers, and Workspace Admins can each create two kinds of key in their workspace: personal keys and legacy workspace keys. Once she holds any of those three roles, she can make either kind. The Claude Code workspace follows a different rule: Claude Code mints a per-user key there at sign-in, and nobody can create keys in it manually from the Console.